**Planning to set `max_tokens=32000` on an ordinary blocking call in Python. Fine?**

Not without streaming. The Anthropic Python SDK requires streaming once `max_tokens` goes above roughly 21k. To stay non-streaming and still ask for very long output, pick a value under that line, such as 20000, then check whether the model's context window ended the response first:

```python
import anthropic

client = anthropic.Anthropic()
response = client.beta.messages.create(
    model="claude-opus-5-6",
    max_tokens=20000,
    messages=[{"role": "user", "content": "A very long report to expand on..."}],
)

if response.stop_reason == "model_context_window_exceeded":
    print("Valid output, but limited by the context window")
```

Claude 4.5 and later models can return that stop reason with no header; earlier models need the `model-context-window-exceeded-2025-08-26` beta header.